`remove`, `delete` and `archive` are the three removal verbs in the Claude Admin API, and each resource uses just one of them. `remove` applies to organization members (`users`) and to workspace members (`workspaces.members`). `delete` applies to invites. `archive` applies to workspaces, service accounts, federation issuers and federation rules. The verbs are the same on the Python SDK accessors under `client.beta.organization` and in `ant beta:organization` CLI commands. Archiving a service account, issuer or rule requires an `org:admin` OAuth token.